**Why two different indexes fit inside one Retriever**

Putting semantic search and keyword search behind one class is simple when both expose the same two operations: adding a text chunk, and returning chunks with scores. In the Python RAG (retrieval-augmented generation) pipeline from Claude Academy's "Claude with Amazon Bedrock" course, those operations are the methods `add_document()` and `search()`. The embedding-based `VectorIndex` and the lexical `BM25Index` both provide them with almost the same API, which is what lets one `Retriever` class wrap the pair and coordinate between them.